A logistics analyst named Mei is writing infrastructure code for a reporting agent. She wants to give it one ready-made ability from Anthropic now and one built by her own team later, and she wonders whether the two are declared in different places.

Both go in the same list. In the Anthropic Terraform provider, a public beta, the `anthropic_beta_agent` resource describes a Claude Managed Agents agent, and its `skills` list holds the skills available to that agent. Each entry can be an `anthropic` block, for an Anthropic skill, or a `custom` block, for a custom skill. The two blocks have the same optional String attributes: `skill_id`, which identifies the skill, and `version`, which pins a version. Mei begins with an `anthropic` entry and will add a `custom` entry beside it.

```terraform
resource "anthropic_beta_agent" "reports" {
  model  = { id = "claude-opus-5-5" }
  name   = "Shipping Reports"
  skills = [{ anthropic = { skill_id = "xlsx" } }]
}
```